**Our redlining agent and the workflow's improvised agents: same treatment or not?**

*We built a redlining agent in Claude Managed Agents and listed it for workflow runs. The workflow also seems to write agents of its own. Are both kinds configured the same way?*

They aren't. In Managed Agents (beta), each thread of a dynamic workflow run, which is a run of a workflow that the session's agent writes, executes one of two kinds of agent. Your redlining agent, listed in `workflows.predefined_agents`, runs with its own configuration, as a roster agent does when a coordinator delegates to it. An agent that the workflow defines is set up from other places. Its system prompt comes from the workflow, and its model is the model of the session agent, meaning the agent the session was created with.